Someone in a Claude Enterprise organization who wants to inspect a single RBAC (role-based access control) Group from the command line needs two values: the group's ID and an API key. With those stored in `RBAC_GROUP_ID` and `ANTHROPIC_API_KEY`, this command fetches the group:

```bash
curl https://api.anthropic.com/v1/organizations/rbac_groups/$RBAC_GROUP_ID -H 'anthropic-version: 2026-10-21' -H "Authorization: Bearer $ANTHROPIC_API_KEY"
```

The command calls the Claude API's Get RBAC Group endpoint, one of the beta organization endpoints. It is not available outside Claude Enterprise.